**Compaction and the memory tool together**

Compaction and the memory tool are complementary Claude API features for long-running agents, and using both is worth considering. Compaction summarizes older conversation context on the server, which keeps the active context small with no client-side bookkeeping. The memory tool lets Claude save information in files under `/memories` that your application stores. Those files hold whatever must survive summarization, so that Claude can read the information back after the conversation itself has been condensed.